A grant applicant in New Zealand who spots an incorrect detail, knows of a funder that isn't listed, or wants to share the outcome of an application can send that in through the feedback tools of Community Funding NZ, the Claude marketplace plugin from All Too Human. No submission takes effect automatically, because a person reviews each one before any change is made.